Skiers ask a resort's chat assistant whether the upper lifts are open, and it checks lift status and then wind speed before replying. The developer disables the send button while an answer is in progress, but the button unlocks after the first Claude API response, long before any answer appears.

The interface is treating each request as a finished turn. When thinking is combined with tool use, on a model such as Claude Sonnet 5.5, the whole tool loop counts as one assistant turn regardless of how many requests it needs. A user message carrying tool results continues that turn, which ends only when Claude delivers its full response. The button should unlock at that point.

The code also shouldn't expect reasoning in every response along the way. Claude determines afresh on each request whether thinking is needed, so any request in the loop can come back without a `thinking` block.